**Q: I have a little script that grabs an MCP server's auth token from `claude mcp get`. After updating Claude Code it just reads `[REDACTED]`. Bug?**

It is an intentional change. Claude Code 2.1.346 changed `claude mcp get` to hide secret header values and secret environment values, and `Authorization` tokens are the example the changelog names. Scripts that read those values from the command's output now get `[REDACTED]` in their place.

Your script is seeing exactly what the release describes: on 2.1.346, `claude mcp get` no longer prints such secrets, so it can't serve as the place your script reads the token from.